The Analytics permission is one of the ways a person gets to see organization-attributed learning in Claude Academy: members whose role includes it can view the data, as can the organization's owners and admins. For courses that count toward the organization, they see the courses themselves, the learner's email address or Claude account ID, the learner's status, and the dates of enrolling, finishing, and earning a badge. Quiz scores, attempts, and time spent are never shown to them.